**Q: A coworker told me that anything a company typed into Claude Enterprise was used to train Claude, and that Anthropic said so when the plan came out. Is that right?**

Your coworker has it backwards. In its September 10, 2024 announcement of the Claude Enterprise plan, Anthropic told Enterprise customers that their data is protected and wrote, "We do not train Claude on your conversations and content." That statement covers both the conversations that people have with Claude and the content involved. Anthropic made it alongside its description of the plan as a way for organizations to collaborate securely with Claude using their internal knowledge.